A customer might type `example.com/docs` into a message with no `https://` prefix, while a help page might offer a link labeled only "Contact support." On Claude Managed Agents (beta), these two cases behave differently. The bare address can still qualify as a URL that has appeared in the session. The worded link hides its URL, so the agent is not always able to follow it. Both outcomes belong to the URL rule of `web_fetch`, the built-in tool that retrieves only addresses already seen through accepted sources.